**Getting member activity as a list of rows**

An administrator of a Claude Enterprise organization who wants activity figures for each member receives them as an array. The array is named `data`, and the type of each entry is `BetaAnalyticsUserActivity`. A caller may send a version string in the `anthropic-version` header, such as `2026-10-21`, but that header is not mandatory. An API key carrying the `read:analytics` scope is mandatory. The Claude API call that works this way is the beta List User Activity endpoint, `GET /v1/organizations/analytics/users`.